**Spotted `DefaultAioHttpClient` in a Claude worker I'm debugging. What's it for, and what does the environment need?**

It changes the HTTP backend of the Anthropic Python SDK's async client. `AsyncAnthropic` uses `httpx2` by default, and passing `DefaultAioHttpClient()` as `http_client` moves it to `aiohttp` for better concurrency. The matching install is `pip install "anthropic[aiohttp]"`, and the class is imported from `anthropic` itself:

```python
import asyncio
from anthropic import AsyncAnthropic, DefaultAioHttpClient


async def main() -> None:
    async with AsyncAnthropic(http_client=DefaultAioHttpClient()) as client:
        message = await client.messages.create(
            max_tokens=1024,
            messages=[{"role": "user", "content": "Hello, Claude"}],
            model="claude-opus-5-6",
        )
        print(message.content)


asyncio.run(main())
```

In this pattern the client is opened with `async with`.